**I assume Shopping by Supraise is US-focused and quotes everything in dollars. True?**

True. The Shopping by Supraise plugin for Claude covers US retailers, and its prices are in USD, meaning US dollars. The retailers named in its Claude marketplace listing are Amazon, Walmart, Target and Best Buy, and the listing indicates that there are more. When Claude shows product cards in the chat with prices from each seller, those figures are US dollar amounts, so the comparison between sellers is made in a single currency.